**What does Conquest say an advisor gets out of using its tool inside Claude?**

Three outcomes are claimed in the Conquest MCP Server listing in the Claude marketplace: "faster meeting prep, more robust plans, and deeper client conversations." These are the listing's own claims. It presents them as the result of connecting Conquest to Claude, where a user can open a client's plan, check goal progress and explore strategies from Strategic Advice Manager® (SAM), Conquest's AI expert system, which does the math.